Two status events, `session.status_terminated` and `session.status_idle`, control when a PHP loop over a Claude Managed Agents session stream (`$client->beta` namespace) exits. They are handled differently. A terminated status breaks the loop with no further test. An idle status needs a look at the stop reason first: if it is `requires_action`, the session is waiting on the client, so the loop continues reading.

```php
if ($event->type === 'session.status_terminated') {
    break;
}
if ($event->type === 'session.status_idle'
    && $event->stopReason->type !== 'requires_action') {
    break;
}
```